**We switched artifacts off, so designs and slide decks can't leave in an export, right?**

That assumption is wrong for Claude Desktop on third-party (3P). An export file includes designs and slide decks even while `artifactsEnabled`, `artifactsDesignEnabled`, or `artifactsSlidesEnabled` is off. This applies once the app is on 18.19841.0 or later, unless `allowedOrganizationUuids` is set, which limits the file to sessions, their files, and project names and instructions.

Comments on a design or deck are left out. For each one, the zip holds the files of up to five saves and its uploads, and these can include content that the user has since removed. It also holds the contents of the design's or deck's own database, a place where a script inside the design or deck can store data.